While reading network logs, Devon notices a pattern. When a Claude Code session calls the team's internal package server, the machine in the middle contacts Anthropic first and reaches the package server afterward. He wonders whether something is misrouted.

The order is expected. Devon's team runs the self-hosted Agent Proxy for Claude Code, and the message that goes out first is a check. A check is a description of a request, and the proxy sends it to Anthropic before it forwards the request to its destination.

Devon should not expect checks and connections to match one for one everywhere. For traffic to the Anthropic API, a single check can cover a session's connections, so a session may open several of those connections under one check.